**`external_key_id`**

`external_key_id` is an optional Create Workspace parameter in the Claude API (`POST /v1/organizations/workspaces`) that holds the ID of a customer-managed encryption key (CMEK) configuration. When it is set, data stored for the Workspace is encrypted with the referenced key. Key configurations are created with the External Keys API, and the organization must have CMEK enabled to use the field. It is write-once: an attached key can be neither detached from the Workspace nor replaced.

```json
{
  "name": "Workspace Name",
  "external_key_id": "ekey_01SDCCSbTxrXDpWc1phhtcfK"
}
```